**Agent Proxy's three allow layers**

Agent Proxy, the network boundary around a Claude Tag sandbox, checks the destination of each outbound request it receives against three allow layers: a credential's rule (its allowed websites), allowed domain entries, and the environment's network access setting. A request goes through if any one layer allows it and no blocked domain stops it. A host that none of the layers allows is blocked. GitHub API requests and git operations are not checked against these layers.